**Partial names and hidden commands in Claude Code**

A partial name never brings a hidden command into the Claude Code `/` command menu. Hidden commands, such as `/heapdump`, are available commands that Claude Code keeps off the menu by design. If the partial name matches nothing visible, Claude Code shows `No commands match "/name"`, even though the hidden command is available to run. The command is listed only once its full name has been typed.